Beatriz manages support for an online furniture shop and wants a worked example of an agent that clears a ticket queue without drowning in its own history.

The Claude Cookbook recipe "Automatic context compaction" (November 24, 2025) demonstrates compaction, the summarizing of history past a token threshold, with a customer service agent. It uses the Anthropic Python SDK (0.74.1 or later), `claude-sonnet-4-6` and seven tools:

- `get_next_ticket()` retrieves the next unprocessed ticket.
- `classify_ticket(ticket_id, category)` picks billing, technical, account, product or shipping.
- `search_knowledge_base(query)` finds help articles and solutions.
- `set_priority(ticket_id, priority)` assigns low, medium, high or urgent.
- `route_to_team(ticket_id, team)` routes to a support team.
- `draft_response(ticket_id, response_text)` creates the customer-facing reply.
- `mark_complete(ticket_id)` finalizes the ticket.

These are functions defined by the recipe itself and exposed with the `beta_tool` decorator. For Opus 4.6, the recipe recommends server-side compaction over this SDK-based approach.